`--from-pr`, a Claude Code command-line flag, was extended in version 2.1.119 (April 23, 2026) to accept three more kinds of URL: GitLab merge requests, Bitbucket pull requests, and GitHub Enterprise PRs. In the same release, `owner/repo#N` shorthand links in Claude Code's output started using the host of the git remote, where they had always pointed at github.com before.